A solo advisor has linked only Wealth.com to Claude and assumes that, with one system, Claude will simply read it directly. The estate-and-tax-brief skill in Anthropic's Claude for Financial Advisors plugin says otherwise. Claude finds the household with a name search and still dispatches subagents, helper agents that each query one system. The skill's main reason is uniformity: every read returns an uninterpreted block from one system, with a status that means one thing. The CRM, estate-plan and tax reads go out whether or not tools were found for their systems. Her CRM section would therefore be written from its read's `NOT CONNECTED` return, never from Claude's tool search. A Step 4 custodian, portfolio or alternatives platform is treated differently and gets a read only where Claude found its tools.